**The key difference between Projects and Skills**

Projects and Skills are two Claude features that Anthropic separates with a pair of phrases in its March 5, 2026 guide "Skills explained." Projects say "here's what you need to know." Skills say "here's how to do things." The guide adds that a Project provides a knowledge base you work within, whereas Skills provide capabilities that work everywhere, in any conversation and any project.